The block `index` in Anthropic's streamed web search example for the Claude Messages API, run on Claude Opus 5.6, traces the whole exchange inside one request:

- 0: opening text
- 1: the search call
- 2: the search results
- 3: the start of the answer text

The last `content_block_stop` event had index 17. A `message_delta` event with `stop_reason` `"end_turn"` came next, and `message_stop` closed the stream.